**Update User and Remove User**

Update User and Remove User are Claude API Organization endpoints that share one path and differ by HTTP method. Update User, sent as `POST`, updates a member's organization role. Remove User, sent as `DELETE`, removes a member from the organization. In each case the `user_id` path segment identifies the member that the request affects.

```
POST   /v1/organizations/users/{user_id}
DELETE /v1/organizations/users/{user_id}
```